**Questions and answers: emergencies and notice under Anthropic's government request policy**

*What does a government normally need before Anthropic will disclose information about a customer or end user?*

It needs valid legal process. Examples are a validly issued subpoena or a validly issued warrant. The policy's exception to this requirement is an emergency of the kind described next.

*Is any urgent situation enough to trigger the emergency exception?*

No. Two conditions have to be met together. First, Anthropic must believe there is an emergency that may result in imminent physical harm or death. Second, providing the information without delay must be something that may avert that emergency. If prompt disclosure could not help avert the danger, the second condition is not met, and the requirement of valid legal process still applies.

*Will Anthropic tell me if a government requests my data?*

By default, yes: Anthropic's policy is to give users notice when their data is requested. It does not do so when it believes the law prohibits it from giving notice, or when other rare exceptions apply.

*Which rare exceptions to notice are named?*

The policy names cases where a child is at risk of harm and cases of emergency. It introduces them with the word "including", so they are examples and the list is not closed.

*So emergencies appear twice in the policy?*

They do. An emergency can be the ground for disclosing information without legal process, under the two conditions above, and an emergency is also one of the rare exceptions to notifying the user.